**What can I actually do once I add MongoDB Atlas (Managed MCP) to Claude? Is it only for looking at data?**

It does more than that. After you sign in with your Atlas account, the MongoDB Atlas (Managed MCP) plugin lets you explore data, manage collections, optimize queries, and generate code that follows MongoDB best practices. It also covers administration: you can manage Atlas resources such as clusters, projects, database users, and network access. All of this applies to MongoDB Atlas clusters only, reached through the Atlas Managed MCP Server. For any other MongoDB deployment, the marketplace listing directs users to the MongoDB (Self-Managed MCP) plugin.